How do you halt the agents that a workflow run has set working in Claude Managed Agents (beta)? You ask the session's agent, which wrote the workflow program, to stop the run. Watching those agents is more direct. Listing, reading and streaming work as they do for any child thread, and your client responds to the agents' tool calls on the primary stream, the session's event stream. Each agent has its own place to work, which the server creates when the workflow needs it. That place is a session thread.